Seeing links to trace files, but no pictures or documents, is expected behavior for one of the two report types in the claude-api skill's hill-climbing eval workflow for Claude apps. That version is the lite report. Rendered artifacts belong to the other version, which comes with ready-made slots that the runner populates through `attachments` lists. Once populated, those slots display their content in the Transcripts tab of the full viewer.